Explaining an experimental workflow at a lab team meeting or on a conference poster starts with listing its steps. For protein crystallization, those might be protein expression and purification, the crystallization itself, and X-ray diffraction. Given that description, Claude can recommend icons and templates for the slides or poster, provided the presenter has authenticated an active BioRender account through the BioRender connector.